**`messages.count_tokens` and `output_config` (Ruby SDK)**

`anthropic.messages.count_tokens`, the token counting method of the Anthropic Ruby SDK, also supports `output_config`. That is the same parameter used for structured outputs, where Claude's response is constrained to a JSON schema. Pass the model, the messages and the format, such as an `Anthropic::BaseModel` subclass. In this example `anthropic` is an `Anthropic::Client`.

```ruby
class Output < Anthropic::BaseModel
  required :value, Float
end

result = anthropic.messages.count_tokens(
  model: "claude-sonnet-5-6",
  messages: [{role: "user", content: "give me a famous number"}],
  output_config: {format: Output}
)
```